**A "Claude Code notice" appeared in a Code session on a Linux laptop. What is it telling us, and does no notice mean we're sandboxed?**

Starting with Claude Desktop 18.19841.1, a local Code session on macOS or Linux displays a **Claude Code notice** when the sandbox for shell commands is turned on but fails to start. From then on, commands run without the sandbox's limits, and your collector receives no event about it.

Don't treat silence as proof of protection. A session that shows no notice can still run shell commands unsandboxed, as happens on Windows devices. The notice is also absent in the case where `bubblewrap`, one of the Linux packages the sandbox depends on, can't start and every shell command fails.